**Three fieldless attributes that describe tool permissions**

Three read-only attributes, none with any fields in its nested schema, describe the permission policy for tool execution when a Claude Managed Agents agent is read through Terraform: `always_allow`, `always_ask` and `auto`. The same trio repeats for the `glob`, `grep`, `read` and `web_fetch` tools. In the public beta Anthropic Terraform provider, the `anthropic_beta_agent` data source groups them in an attribute called `permission_policy`, found in each tool's config under `tools.agent_toolset_20260401.configs`.

```
tools.agent_toolset_20260401.configs.glob.permission_policy
tools.agent_toolset_20260401.configs.grep.permission_policy
tools.agent_toolset_20260401.configs.read.permission_policy
tools.agent_toolset_20260401.configs.web_fetch.permission_policy
```